Effort is the main control for speed and cost on Claude Haiku 5.5 (`claude-haiku-5-5`). In a Messages API request, it is set through the `effort` key inside the `output_config` parameter. The `low` level is both the cheapest and the fastest. With the Anthropic Python SDK, the setting is this argument to `client.messages.create`:

```python
output_config={"effort": "low"}
```